**Q: I just installed the litigation-legal plugin from claude-for-legal. If I've got a couple of minutes before a call and want to know where things stand across my cases, is `/portfolio-status` the right one to run?**

Yes, that is the situation it was written for. The `/portfolio-status` skill in Anthropic's litigation-legal plugin is meant for requests like "where do we stand" or "how many open matters", and for any rollup or status across all active matters. Its stated purpose is one read that answers three questions: "what do I own right now, what needs attention, and what's slipping?" The output is meant to be scannable, and the skill describes its reader as "a counsel who has three minutes before their next call."